An error handler wrapped around a Claude API call can stay silent even though the request was turned down. The reason is that safety classifiers, present on some Claude models, may decline a request, and the API hands that decline back as a normal response. Since no error is produced, logic that reacts only to errors lets it pass. Claude Platform names this outcome a classifier refusal.